Carmen wanted one MCP Inspector session showing both her own saved MCP (Model Context Protocol) servers and the ones in a teammate's file. She passed `--catalog` for her writable list and `--config` for the teammate's read-only file. The web client rejected the command, so she wondered whether the terminal clients would be more lenient.

They are not. The two flags are mutually exclusive, and the web, CLI, and TUI clients all reject the pair identically. The CLI and TUI resolve both flags through shared code and the web client applies the same rules, so each flag has one meaning everywhere.

Carmen runs them separately:

```bash
mcp-inspector --catalog ./mine.json
mcp-inspector --config ./teammate.json
```

Neither flag combines with an ad-hoc target, meaning a single server named directly as a command or URL, so appending `node build/index.js` to either line is also ruled out.